A product designer at a software firm needs an assistant that can both read a flowchart and draft one, and her last tool stalled halfway through a big project. She asks colleagues whether anyone has reported better results.

One report comes from Workato's team in Anthropic's case study on the company. They observed Claude's ability to generate and interpret structured outputs, meaning organized formats such as diagrams, mockups and summaries. The ability runs in both directions: producing these formats and making sense of existing ones. The same team noted that large projects can cause other models to time out or lag. These are Workato's own observations, given without naming a Claude version or the other models involved, and they form part of the company's explanation for building its workflows on Claude.